A public library's reading advisor looks up titles through an MCP server connected to the catalogue. The designer imagines search hits sliding onto the screen one by one, the way the advisor's sentences already type themselves out.

Claude Managed Agents can't supply that effect. The typing comes from live previews, which a stream connection requests with `event_deltas[]`, and previews render assistant text only. Tool use, tool results and MCP results are never previewed, so no `event_delta` carries part of a catalogue lookup.

The parameter takes just two values. `agent.message` produces an `event_start` followed by text deltas. `agent.thinking` produces an `event_start` alone, a signal that thinking has begun, with no content to read. Any other value returns a 400. The workable design streams the advisor's prose progressively and treats the lookup as a step with no partial output to display.